**Q: My assumption is that with the OpenRush plugin Claude just estimates rankings from what it already knows. Is that how it works?**

No, the OpenRush listing in the Claude marketplace describes something different. It says that Claude, when connected to OpenRush, can pull real ranking data from live Google SERPs (search engine results pages) and from a full search index. The rankings therefore come from search data that OpenRush supplies. The listing adds that Claude can use the connection to find your competitors, find keyword gaps, and audit a site for issues. These capabilities are the listing's own claims and depend on OpenRush being connected to Claude.